John Smith emails a charity fun run to sign up and adds that he'll push a stroller. The registration script uses structured outputs on Claude Fable 5.1 with this schema:

```json
{
  "type": "object",
  "properties": {
    "notes": { "type": "string" },
    "name": { "type": "string" },
    "email": { "type": "string" },
    "age": { "type": "integer" }
  },
  "required": ["name", "email"],
  "additionalProperties": false
}
```

The saved entry says nothing about a stroller:

```json
{
  "name": "John Smith",
  "email": "john@example.com",
  "age": 35
}
```

Claude 5.5 and earlier models follow schema order and can skip an optional property. Here Claude began at `name`, so the earlier `notes` could no longer appear, although the email supplied a value. The request still succeeded, which is why no alert fired. Moving `notes` below `name` and `email`, or requiring every property and allowing `null` where a value may be missing, is the fix.